**I'd like to follow an MCP group, but I can't commit much time. Is it all-or-nothing membership?**

No. SEP-2149, the Final process proposal on MCP group governance created 2025-01-15, defines tiered participation because different engagement levels serve different community needs:

- **Observers** can learn without commitment.
- **Participants** can contribute without the full responsibilities of a Working Group (WG) Member.
- **WG Members** take on accountability and get decision rights, primarily in WGs.
- **Leads/Facilitators** provide operational continuity.

Observer fits someone who only wants to follow along, and Participant fits someone who wants to contribute without taking on member duties.